Running Claude Code older than v2.1.348, or in a session with a limited watch such as one on a Claude API key or Amazon Bedrock, can produce a review with no commit on GitLab, Bitbucket, or Azure DevOps. (A watch is Claude's ongoing work on the pull request.) So can a new branch in a clone with more than one remote or with the host blocked by network settings, and a self-hosted server whose web API is unusable or whose server question got **No** or **Not now**. In these cases `/ship` shows no `/ship didn't commit or push` message, and you push the branch yourself.